**Which Zoom SDK release does the Linux Video SDK guidance in the Zoom plugin target?**

The video-sdk/linux skill documentation in the partner-built Zoom plugin, found in Anthropic's knowledge-work-plugins repository, states that it is based on Zoom Video SDK for Linux v2.x. It names the major version line only, without a specific minor or patch release. Its guidance, such as using heap memory mode for raw data, running a GLib main loop, keeping SDK calls on the main thread and treating the command channel as session-scoped, was written with that v2.x line as its basis.